A platform engineer for a board-game publisher's rules chatbot keeps a sticky note that says "unknown caller on our key = probably Anthropic." She wants an exact test to replace the guess. The key is a customer-managed key: one that her team created in its own key management service, registered with Anthropic, and attached to a Claude Platform workspace that uses Enterprise Frontier Safeguards (EFS, in beta). In AWS CloudTrail, Anthropic's calls to that key can be recognized by two fields:

- `userIdentity.accountId` is `915198916910`
- `userIdentity.principalId` ends in `:anthropic-cmek`

Any call from outside her own team should show both. These calls appear once the key takes effect, and there isn't one for every request. If an outside caller doesn't match, she contacts her Anthropic account team.